"Will this leave another background service running on my laptop?" an infrastructure engineer asks when a teammate proposes adding a vulnerability scanner to their coding setup. He has also heard that Anthropic has a hosted security product and wonders whether this is the same thing.

The tool in question is the Claude Security plugin for Claude Code. It is the in-session version of Claude Security, which is Anthropic's hosted product for vulnerability detection and patching, described at https://claude.com/product/claude-security.

The answer to his first question is no. The plugin runs entirely inside the user's Claude Code session, with no separate process and no daemon. A scan and a fix both take place in that session, under his permissions, and he starts them there with `/claude-security`.